# Dreaming: consolidating past transcripts into a new memory store

Dreaming is a batch job used with Claude Managed Agents. It reads an existing memory store (persistent storage that an agent reads and writes across sessions) together with past session transcripts, runs a model over them, and writes distilled memories into a new memory store. The "Agents that remember" workshop from Code with Claude 2026 says that Dreaming "turns raw conversation history into structured recall", so that the agent improves from its own transcripts.

A single run is called a dream. Its `inputs` are the material it reads from, for example an existing store plus historical and recent sessions. Its `instructions` field is an optional steering prompt that shapes how the dream organizes what it extracts. The job runs asynchronously, and its output is a new store.

The workshop, whose setup requires opting into the research preview, starts a dream with the preview `ant` CLI:

```bash
DREAM=$(ant beta:dreams create \
  --model claude-opus-4-7 \
  --input "{\"type\":\"memory_store\",\"memory_store_id\":\"$MEM\"}" \
  --input "{\"type\":\"sessions\",\"session_ids\":[\"$HIST1\",\"$HIST2\",\"$HIST3\",\"$SES_C\",\"$SES_D\"]}" \
  --instructions "I am attending CwC, and I want to remember what I've learned." \
  --format json | jq -r .id)
echo "DREAM=$DREAM"
```

The model named in the command is `claude-opus-4-7`. The `--input` flag appears twice: once with type `memory_store` for the store in `$MEM`, and once with type `sessions` for a list of session IDs. That list has five members. `$HIST1`, `$HIST2` and `$HIST3` are historical sessions seeded by the workshop's bootstrap script, while `$SES_C` and `$SES_D` are the two sessions that ran with the memory store attached. Piping the JSON output through `jq -r .id` captures the dream's ID.